**Q: I'm sending a bunch of screenshots to Claude in one API call and it's complaining about size. How do I know which ones are too big, and how small they need to be?**

The error tells you both. The Messages API (`POST /v1/messages`) returns HTTP 400 with the code `image_dimensions_too_large` when the longest side of one or more images in the request exceeds the image size limit. This limit is about pixel dimensions.

The offending images are listed in `paths`, and `max_side_length_pixels` gives the bound. For each listed image, scale it so that neither its width nor its height exceeds `max_side_length_pixels`, or remove it from the request. Then retry.